Work that touches the Anthropic organization as a whole, not a single workspace, goes through organization-level routes in Claude Models on Google Cloud (Anthropic managed). The permissions checked on the organization are missing from the viewer and user roles, and those two roles can't open the Claude Console either. For a person who needs one or both of these, the only predefined IAM role that fits is `roles/claude.admin`, granted on the project.